The AthenaHQ plugin is listed in the Claude marketplace. It lets authorized users do two things from Claude: analyze their brand's AI visibility and manage their AthenaHQ workspace. The plugin works with metrics, sources, competitor benchmarks and content workflows. AthenaHQ itself is a platform that measures and improves how brands appear across AI answer engines.